Hold on to a workspace's previous bucket, and leave Anthropic's access to it in place, because neither switching buckets nor leaving Enterprise Frontier Safeguards (EFS, beta) takes effect right away. After you replace one Amazon S3 bucket with another in a single Claude Console save or Admin API request, the former one may continue to get new Sealed Safety Data for a while. That kind of customer-owned storage move is not, on its own, a cause of new data going to Anthropic-managed storage.